**The tags page as a bulk loader for values**

The claude.ai tags page, at `https://claude.ai/admin-settings/tags`, is where an owner of a Claude Enterprise organization can import a CSV file that adds many values to a project tag key's list in one step. A tag key is a reporting category such as `cost_code`, and its values are the codes. The Admin API for project tags, in beta, works differently: every add-value request carries a single value.